**`is_lost()`: classifying `5xx` responses from `auth.claude.com`**

`is_lost()` is a helper in Anthropic's Python refresh sample for Claude Platform Linked billing (Claude Platform OAuth beta). It returns True for a `5xx` response that can follow a token refresh that took effect. One case is excluded: a `503` refusal, which has `"type": "error"` at the top level of the JSON body and also a `retry-after` header. Such a refusal leaves the refresh token valid. The `error_body()` helper returns the parsed JSON object, or an empty dictionary.

```python
def is_lost(response: httpx2.Response) -> bool:
    if response.status_code < 500:
        return False
    refused = (
        response.status_code == 503
        and error_body(response).get("type") == "error"
        and "retry-after" in response.headers
    )
    return not refused
```